Every slot is taken at a wholesale florist. Its delivery-scheduling server is linked to Claude through three Kubernetes pods, and the developer needs somewhere to put a replacement deployment with a new certificate setup.

An MCP tunnel in Claude Enterprise should have no more than three tunnel clients (pods and hosts across all installs), or one can be refused. Changing the certificate option adds a second install, so space is freed before that install is created.

For the florist's Helm case, with three clients running, the developer lowers `gateway.replicaCount` on one install and applies the change first. A tunnel with two added hosts (extra Docker Compose machines) makes room another way, by removing one of those hosts first. That host comes back later, with the second install as its first host, once the second install has passed the setup page's tool call test.